**How the `Proxy-Authorization` header gets onto runner, hook and session traffic**

In a Claude Code self-hosted environment (public beta for Team and Enterprise plans), setting `--proxy-authorization-command` or `--proxy-authorization-file` (v2.1.238+) changes the `HTTPS_PROXY` or `HTTP_PROXY` value that the runner, its lifecycle hooks, and every session see. The value you set is replaced with a local one, and the header is attached on the way to your proxy without the runner ever logging its value. The component doing this is the runner's own listener, a forward proxy on `127.0.0.1`. It starts ahead of control-plane registration, and a failure to start it makes the runner exit.